**Holding a credential on the proxy's side**

An administrator who wants a credential to stay with the proxy, when Claude Code sessions go through a self-hosted Agent Proxy, should use a secret reference. Saving the credential in the organization's settings has a different result, because Anthropic stores what is saved there. The proxy can be set to refuse secrets from the organization's settings, but turning that on doesn't end Anthropic's storage of them. The secret reference is the tool that keeps the secret proxy-side.